**Each product team has a role with all Claude Platform on AWS actions on its own workspace ARN. Can a team attach an encryption key or join a telemetry destination without asking us?**

Yes to both, within limits. Allowing `aws-external-anthropic:*` on one workspace ARN filters out the encryption key actions and the account-scoped telemetry destination actions, so the team's role doesn't hold those. Two workspace-level abilities remain:

- **Encryption keys:** the role can attach a key to its own workspace through `UpdateWorkspace`, as long as the key is already registered.
- **Telemetry destinations:** given a destination's ID, the role can add its own workspace to that destination or remove the workspace from it.

The filtering is silent, so the policy text alone makes the role look broader than it is.